**Authenticating the Anthropic client**

A developer who prefers not to pass a key when creating the Anthropic client can place it in an environment variable instead, and that variable is called `ANTHROPIC_API_KEY`. Handing the API key over directly at client initialization is the other option. Both methods appear as the correct answer to a test question in the evaluation run of Anthropic's Claude Cookbook guide on retrieval augmented generation, published July 2, 2024.